**Which rule wins when Claude Code has two sources of tool restrictions**

In a Claude Enterprise organization that uses Claude Code, tool access can be limited from two directions, and the tighter limit is the one that takes effect. If either side restricts a tool more than the other, Claude Code follows that side. The two sources are the organization's connector permissions, which govern connectors and their tools, and Claude Code Managed Settings. Their combination rule is called most-restrictive, so an admin investigating an unavailable tool has reason to check both.